**Inputs that end `requires_action` early**

`requires_action` gives way to `running` once you answer the last call that waits on you. With async tools in Claude Managed Agents (beta), four inputs can make that change sooner, while other calls still wait:

- An answer to one call.
- An accepted message.
- A message from inside the session, such as a subagent's reply.
- An update that removes a waiting call's tool.

The thread can then go idle again with no response from the agent.